**Q: What is Phase 3 of the asset-comps skill actually for?**

Phase 3 is Synthesis. In the asset-comps skill in Anthropic's GitHub repository anthropics/life-sciences, it is described in `references/03-synthesis.md` and runs when this condition holds:

```
current_phase == "synthesis"
```

Its job is to turn the research findings into a well-organized competitive map for the subject asset, meaning the drug being analysed. The map opens with what the landscape means for that asset and sets the main rivals against it. Everything after the opening is a reference document, dense with facts and written to be read through.